`pip index versions anthropic` is the check to run before writing a 1.x pin for the Claude API's Python SDK:

```bash
pip index versions anthropic
```

Its output confirms whether a 1.x release has really been published. When several appear, use the newest 1.x. When none appears, stop the upgrade, because a requirement for an unpublished version would be uninstallable.